Aisha wants to hand a long refactor on her laptop's project to the cloud. She runs `claude --cloud` in Claude Code, and it refuses to upload her local repository, although an Owner at her pharmacy software company has turned cloud sessions on.

Her Claude Enterprise organization has the unified HIPAA configuration applied, and under it uploading a local repository is off, even with cloud sessions enabled. The session can start from GitHub instead, which takes three things:

1. Aisha connects GitHub if she hasn't already. This needs an Owner to turn GitHub on at **Organization settings > Connectors**.
2. She has the Claude GitHub App installed on the repository.
3. She pushes her branch.

The organization's Business Associate Agreement with Anthropic doesn't cover data that leaves through GitHub.